A junior associate at a wealth management firm has two jobs this week: gather background for an investment committee review and prepare material for a senior partner's meeting with a retired couple. Writing everything from scratch would take too long, and she would like finished pieces she can draw on for both. The Capital Group plugin for Claude offers Capital Group's client-ready articles and charts, and its Claude Marketplace listing names three uses for them: research, due diligence and client conversations.

The committee review falls under research and due diligence, while the meeting with the couple is a client conversation, so the same body of Capital Group articles and charts can inform each task. She reaches them from inside Claude once the plugin is added, provided she has the required Capital Group Capital Ideas Pro account.